**Q:** Porting a Claude Managed Agents definition from JSON to Terraform. Can I paste my `type` and `name` fields into HCL as they are?

**A:** The shape differs. With the Terraform provider, the built-in toolset for Claude Managed Agents (beta) goes in the `tools` argument of an `anthropic_beta_agent` resource. The toolset identifier and each tool name become keys instead of values of `type` and `name` fields:

```hcl
tools = [
  {
    agent_toolset_20260401 = {
      default_config = { enabled = false }
      configs = [
        { bash = { enabled = true } },
      ]
    }
  },
]
```

So `"type": "agent_toolset_20260401"` turns into the key `agent_toolset_20260401`, and `"name": "bash"` turns into the key `bash`. This example turns every tool off by default and enables only `bash`.